An application on the Claude API may notice that selection accuracy falls as more tools are added, or that tool definitions take up over 10k tokens. Other signs point to the same remedy: a library that keeps growing, a count of 10 tools or more, or several MCP servers combined into 200+ tools. A single one of these is enough reason to adopt the tool search tool, which loads definitions on demand.